**Q: Claude Code plugin commands have ! for bash and @ for files, so I figured there's another symbol I need for calling my plugin's agents and skills. Which one is it?**

The examples don't use a symbol for this. In the command-development skill of the plugin-dev plugin (anthropics/claude-plugins-official), a plugin command invokes agents and skills in plain prose. To delegate a complex task to a plugin agent, the command says:

```markdown
Launch the [agent-name] agent for [task description].
```

To draw on a plugin skill for specialized knowledge, it says:

```markdown
Use the [skill-name] skill to ensure [requirements].
```

The example command `commands/complete-review.md` uses both kinds of sentence. One phase reads "Launch the code-quality-reviewer agent for detailed analysis." and the next begins "Use the coding-standards skill to validate:" before listing naming conventions, code formatting and other checks.